**Q: Could someone trace the whole path for me, from creating the Zoom Video SDK for Linux object to watching another participant's video?**

The Zoom plugin's complete navigation example descends the SDK hierarchy one level at a time. At Level 1, the SDK singleton, it calls `CreateZoomVideoSDKObj()`, `initialize(init_params)` and `joinSession(session_context)`. Level 2A is session info, reached with `getSessionInfo()`. Level 3 is users, where `getRemoteUsers()` supplies the remote participants. At Level 4 it takes the first remote user with `GetItem(0)`, gets that user's video pipe, the object that delivers raw video, and subscribes at 720P with `videoDelegate`, your object that receives the frames.

```cpp
IZoomVideoSDK* sdk = CreateZoomVideoSDKObj();
sdk->initialize(init_params);
sdk->joinSession(session_context);

IZoomVideoSDKSession* session = sdk->getSessionInfo();
IVideoSDKVector<IZoomVideoSDKUser*>* remote = session->getRemoteUsers();

IZoomVideoSDKUser* remoteUser = remote->GetItem(0);
IZoomVideoSDKRawDataPipe* videoPipe = remoteUser->GetVideoPipe();
videoPipe->subscribe(ZoomVideoSDKResolution_720P, videoDelegate);
```